**Q: My Claude Managed Agents agent uses skills, and I'd like to try a self-hosted sandbox on a MacBook. Do the Linux instructions carry over unchanged?**

Two things change when you start the worker. First, the working directory: macOS has a read-only root volume, so `mkdir` can't create `/workspace`. Point the `ant` worker, the process that runs the agent's tool calls on your Mac, at a directory in your home directory:

```bash
mkdir -p ~/workspace
ant beta:worker poll --workdir ~/workspace
```

Second, because your agent uses skills, add that directory's full path to the agent's system prompt. This prints the full path:

```bash
echo ~/workspace
```

Self-hosted sandboxes are in beta. If the session will also use memory stores, prepare the macOS host for them beforehand.